**Q: Sometimes a participant's video subscription fails in my Windows Zoom Video SDK app, and I'd love to log why. Is there a callback that gives me the cause?**

There is. The Windows rendering example in the Zoom plugin's Video SDK skill (anthropics/knowledge-work-plugins) handles canvas subscription failures in the delegate callback `onVideoCanvasSubscribeFail`. A canvas is the object through which the SDK renders a user's video to your window. The callback receives a `ZoomVideoSDKSubscribeFailReason`, the affected user and a `void*` handle, and the example switches on the reason.

```cpp
void onVideoCanvasSubscribeFail(ZoomVideoSDKSubscribeFailReason reason,
                                 IZoomVideoSDKUser* user, void* handle) override {
    switch (reason) {
        case ZoomVideoSDKSubscribeFailReason_HasSubscribe1080POr720P:
            std::cout << "Already have a 1080p/720p subscription" << std::endl;
            break;
        case ZoomVideoSDKSubscribeFailReason_HasSubscribeExceededLimit:
            std::cout << "Subscription limit exceeded" << std::endl;
            break;
        case ZoomVideoSDKSubscribeFailReason_TooFrequentCall:
            std::cout << "Calling too frequently - add Sleep(200)" << std::endl;
            break;
    }
}
```